**Q: The Claude API quickstart samples look broken to me. They create a client without passing a key anywhere. Surely I have to paste my API key into the constructor?**

No, the empty constructors are intentional:

```text
Python:      anthropic.Anthropic()
TypeScript:  new Anthropic()
C#:          new AnthropicClient()
Go:          anthropic.NewClient()
```

These Anthropic SDKs find credentials on their own. If the `ANTHROPIC_API_KEY` environment variable is set, the client reads it. If it isn't, the client uses the credentials from signing in with Anthropic's `ant` command-line tool. Do one of the following before running your program:

```bash
export ANTHROPIC_API_KEY="sk-ant-..."
```

```bash
ant auth login
```

When you have done both, the environment variable is the one that gets used. For local development, the CLI sign-in is the recommended option.